**An answer arrived, yet the thread stops there**

Picture an agent on a Claude API message thread (beta) with server-side fallback enabled. It receives a complete reply, but a model other than the requested one wrote it. The agent has the reply like any other, yet it can't use the reply's `id` to carry the thread forward, because the API didn't store that turn. The reason is a basic property of message threads: one thread keeps one model, which excludes turns written by a fallback model.